**Domain claims, data moves and withholding**

Withholding, on the Claude Compliance API user preferences endpoint (beta, Claude Enterprise only), applies to `conversation_preferences` and `cowork_global_instructions` together. A domain claim asks people to move their personal account's data into an organization or start fresh without it. Choosing to start fresh triggers withholding, and so does missing the claim's response deadline. The third trigger is starting to move personal account data into an organization before September 1, 2026 (UTC), with or without a domain claim, finished or not. The organization involved can be any one, even outside your parent organization.